**Our Claude Enterprise organization has HIPAA readiness turned on. Does that change what the Compliance API gives us for sessions on people's machines?**

Yes, it changes both product coverage and storage time. With HIPAA readiness enabled, the local session endpoints (`/v1/compliance/apps/sessions/local`) return sessions from Cowork and Claude Code only. Local sessions from other products, such as Claude Science, Claude for Microsoft 365, the Google Docs, Sheets, and Slides add-ins, and Claude in Chrome, are not returned.

Captured session content in these organizations is stored for 30 days. If you export local Cowork or Claude Code transcripts, retrieve them within that 30-day storage period.